**Is clearing the Office add-in cache safe for Claude chats?**

Clearing the Office add-in cache does no harm to Claude Office add-in chats on a Mac, where cached files and stored data sit in different directory trees. Windows behaves differently, and Anthropic's `claude-for-msft-365-install` plugin counts this among the situations that call for an export beforehand. There the add-in's storage is nested in the same folder that gets deleted during a cache clear, so the conversations disappear along with the cache. That folder is named `Wef`.